**The profile read grant as a switch in Anthropic Sandbox Runtime on Windows**

Anthropic Sandbox Runtime (srt) restricts the filesystem and network access of processes at the operating-system level. In its Windows support, which is alpha, sandboxed commands can read the tool directories of a user's profile through a *profile grant*: read access recorded on disk, normally applied by `windows-install`.

The existence of that recorded grant is what turns profile reading on. `initialize()`, which starts a sandbox session, does not create one. If the grant was skipped at install or later removed with `profile forget`, a session behaves exactly as it would without the feature, and `SandboxManager.getWindowsProfileRead()` returns `'absent'`. A current grant makes it return `'granted'`.

A third possibility is a grant that is recorded but cannot be relied on, and this is the only case in which `initialize()` rejects with `profile_grant_outdated`. The grant's run may not have finished. It may come from a release with another list of readable and excluded paths, in which case a path excluded since, or a directory dropped from the list, would otherwise stay readable. It may belong to another profile directory. Or its record may be unreadable or lack its list of exclusions. The user then runs `grantWindowsProfileRead()` or `windows-install` again, or calls `forgetWindowsProfileRead()` to go without the grant.

Some of these situations repair themselves. When a newer release narrows the list and the grant was made on the same profile, or when a grant's own run was cut short, `initialize()` runs the grant again before the session starts, as the user and with no prompt. A list that widens what is readable, a grant for another profile, a removal that was cut short and a record newer than the release are never applied automatically and reject with `profile_grant_outdated`.